Fast mode on Vertex was added in Claude Code 2.1.322, and it was the only item in that version's changelog entry. It covers three regions: global, us and eu. If Vertex refuses fast mode, Claude Code falls back to standard speed. Claude Code is Anthropic's agentic coding tool, used in the terminal, in an IDE, or by tagging @claude on GitHub.